Three Opus models, two Sonnet models and one Haiku model share a rule about sampling parameters. The Opus models are Claude Opus 4.6, Claude Opus 4.5 and Claude Opus 3, with Opus 3 available through model access on request. Claude Sonnet 4.6, Claude Sonnet 4.5 and Claude Haiku 4.5 complete the group. The rule they share is to leave `temperature`, `top_p`, and `top_k` out of Claude API requests whenever generated text must keep its mark, Anthropic's text watermark.